`output_config={"effort": "high"}` is how a Python SDK call to the Claude API sets thinking depth on Claude Opus 5.6, Claude Sonnet 5.6 and Claude Opus 5.5. These models always think, and they return a 400 for both a thinking budget (`budget_tokens`) and `{"type": "disabled"}`. The `thinking` parameter can be omitted, leaving effort as the control.

```python
response = client.messages.create(
    model="claude-opus-5-6",
    max_tokens=16000,
    output_config={"effort": "high"},
    messages=[{"role": "user", "content": "Plan a database migration"}]
)
```